An operations director asks where his plant's settings are kept after setup and why the pricing figures seem to live somewhere else. Claude for Manufacturing splits its config profile into two artifacts. The first is the `## Plant context` block, a Markdown file at `profile_path`, which the command `plant_setup.py find` locates. It is kept on the private `Plant setup: <company>` page, and every skill reads it at run time by heading match. The second is the `## Plant rates` block, a Markdown file at `rates_path`, kept on the private `Plant rates: <company>` page. That block is read by the skills that price, following the rules in `shared/secret-config.md`. He will therefore find general plant configuration on the setup page, while the rates sit in a separate file with its own page.